**Protection against an accidentally missing policy**

A settings lookup that comes back with `None` could, in a looser design, switch off URL checking without anyone noticing. The browser toolset for Claude, in beta in the Python and TypeScript SDKs, prevents that by treating the value as an instruction to refuse all navigation to URLs. The values that trigger this are `url_policy=None` in Python and `urlPolicy: null` in TypeScript. Leaving the option out entirely, or passing `undefined` in TypeScript, is different: then no URL is checked. Here `MyBrowser` is your driver and `backend` operates the browser.

```python
policy = None  # what your configuration returned
browser = MyBrowser(backend, url_policy=policy)  # navigate to a URL is refused
```